**I'm new to this and trying to picture when I'd reach for the Gmail connector in Claude. What situations is it meant for?**

The Claude marketplace listing for the Gmail connector names three. The first is finding a message that you remember sending. The second is catching up on email chains that you missed. The third is preparing for meetings. In the listing's own words, the connector is "Perfect for finding that message you remember sending, catching up on email chains you missed, or preparing for meetings." All three draw on Claude's ability, once Gmail is connected, to search your messages and read entire email threads.